**Q: We merged an approvals policy to main and our automatic Code Review comments vanished. We're only in observe mode, so what happened?**

This is expected behavior in Claude Ship. Once the Claude Approvals policy file, `.claude/approvals.yml`, is on the default branch, automatic Code Review reviews normally stop on a pull request unless a rule that matches it names this classifier:

```
claude/code_review
```

Observe mode, where the check reports what your policy would decide, is no exception: the behavior applies there as well as to enforced policies. To keep automatic reviews, add the `claude/code_review` classifier to a rule that matches those pull requests. Code Reviews that a policy asks for are billed. Claude Approvals is in public beta on Team and Enterprise plans.